A university IT administrator knows that the physics department's Slack workspace has about 300 channels, yet his report built on the Claude API shows only 14. He suspects a paging bug, but the response came back with `next_page` set to null, so no further pages exist.

The count is expected. The beta Claude Tag endpoint List Slack Channels (`GET /v1/organizations/claude_tag/slack_channels`) returns only channels that are set up. A channel that is not set up is left out entirely, and Slack itself holds the full list of a workspace's channels. For a report on which channels still lack setup, he takes the complete list from Slack and compares it with the `slack.channel_id` values that the Claude API returns. Any Slack channel missing from the API's results is not set up.